**Q: I moved our MCP server into a marketplace plugin and met the requirements, but it still won't load on the host in Claude Desktop SSH sessions. What else could block it?**

Look at the SSH host, where the Claude Code engine runs in a remote session. Any one of these can keep a plugin's MCP server from loading there:

- A `managed-mcp.json` file on the host.
- `disableSideloadFlags`, `allowedMcpServers`, or `deniedMcpServers` in the host's Claude Code managed settings.
- A setup in which your organization starts Claude Code on the host itself.

Don't work around the problem by copying a managed server into Claude Code's own configuration on the host. The session never loads a server there that has a managed server's name.